**Letting a mod act on highlighted text**

Amara is writing a Claude Code mod, a plugin that may modify deeper behavior. She wants users to highlight a passage on screen and have her mod work with it, and she would like to know which part of the transcript it came from.

Claude Code 2.1.288 added a call for mods that provides this:

```js
$.ui.selection()
```

It returns the text that the user last selected in fullscreen mode. When the selection lies within one transcript row, it also returns that row.

Two conditions shape her design. The text is the last selection made in fullscreen mode, so her users need to highlight there. The row comes back only when the selection stays inside a single transcript row, so her mod should not count on having a row for a selection that crosses several.